**What stays on a lost tablet**

A developer at a film production company writes a lost-equipment workflow. When a location scout leaves a tablet on a train, the workflow signs her out of Claude and marks the ticket "device cleaned." A reviewer asks whether that label is true.

It is not. In a Claude Enterprise organization, the beta Admin API request `POST /v1/organizations/users/{user_id}/sign_out` ends the member's sign-in sessions, trusted devices, and the OAuth tokens issued for this organization. It doesn't delete anything already stored on a device, so whatever the tablet holds remains there. Computers linked to Cowork also stay linked after the request.

The workflow should still send the request, using a `write:members` key and the header `anthropic-beta: admin-user-sign-out-2026-10-08`. The ticket can then say "signed out," with the stored data and any Cowork-linked computers left open as separate items for IT to review.